A tunnel at capacity can keep a Claude Enterprise MCP tunnel client waiting while its diagnostic reports nothing wrong. A client refused at the limit repeats `relay authenticated`, and logs `relay reports this tunnel at capacity` only in about the first minute of the wait. A second case also slips past the diagnostic: a log that shows `exceeds limit 100`. Rule out both whenever the client never connects despite a clean result from `doctor`. Research preview tunnels are covered from release 3.0.0.